The Local Falcon MCP server, which connects Claude to a Local Falcon account, manages scheduled campaigns across multiple locations and keywords. Six of its campaign tools act on campaigns: `createLocalFalconCampaign`, `updateLocalFalconCampaign`, `runLocalFalconCampaign`, `pauseLocalFalconCampaign`, `resumeLocalFalconCampaign`, and `reactivateLocalFalconCampaign`. Two more deal with campaign reports: `listLocalFalconCampaignReports` and `getLocalFalconCampaignReport`.